Stating one's values, goals, and constraints gives later AI interactions the right context, and that is what learners do in the two-lesson opener, "Introduction and AI Fluency framework." One lesson each follows on "How AI works," "The Description-Discernment loop," and "The Delegation-Diligence loop." Two lessons under "Putting it all together" finish the sequence. These five parts make up the Claude Academy course "AI Fluency for small businesses."